Some of the old Constitutional Law finals that Kwame collected from his study group have a name printed in the header, and some are anonymous photocopies. He wonders whether he needs to sort out who wrote each one before asking for help.

The exam-forecast skill in Anthropic's claude-for-legal law-student plugin handles this from the materials themselves. It treats same-professor exams as the highest-signal input, so when uploaded past exams carry a professor's name, it uses that name to match patterns. When they do not, it matches on subject and structure instead. The skill tells Claude not to ask the user to type in the professor's name and to use what is in the materials. If Kwame mentions the name in conversation on his own, that is fine; Claude simply does not prompt for it.